The Consensus connector for Claude responds to research questions asked in plain language. Its Claude marketplace listing says that it searches more than 400 million academic papers, drawn from Semantic Scholar, OpenAlex, and PubMed. From that search it returns the most relevant studies, which lets answers cite the research that stands behind them.